# Design note: when an MCP host fetches skill files

**Scope.** This note covers fetch timing in a host application that consumes Agent Skills (directories with a `SKILL.md` and optional supporting files) from Model Context Protocol (MCP) servers. It follows the host sketch in SEP-2640, the MCP Skills Extension (created 2026-04-23, Final). The sketch is an illustrative recommendation; as a Final SEP it records the design as accepted, and later changes appear in the current MCP specification.

**At startup and on connection change: listings only.** The host builds one registry from local skill directories and from `skills/list` on each connected server declaring `io.modelcontextprotocol/skills`. Fetching `SKILL.md` or a supporting file here is prohibited (MUST NOT). Nothing is lost, because the listing entry's `frontmatter` carries all that the registry requires.

**What the registry holds.**

| Field | Filesystem skill | MCP skill |
| - | - | - |
| Purpose | `name`, `description` | `name`, `description` |
| Origin | Local directory | Server identity and `SKILL.md` resource URI |

**At load time: fetch on demand.** When the model calls `read_skill`, the sketch's loading tool taking `server` and `uri`, the recorded origin decides the route. A filesystem skill comes from disk. An MCP skill comes from a `resources/read` request to its originating server, issued at the moment of the call and no earlier. The exception is a verified copy already in the host's cache, which removes the need for the request.

**At file access: resolve per read.** A host may present supporting files as local paths by mounting each server's `skill://` namespace at a virtual path, instead of offering a separate `read_resource` tool. Each server gets its own mount root so that the path carries the server identity, and reads under it become `resources/read` calls. The mount resolves each read when it happens and MUST NOT be populated by downloading the skill's files in advance.